`openssl req -x509` creates the certificate authority (CA) for the "Your own CA" option of a Claude Enterprise MCP tunnel. Run it with OpenSSL 3, in bash or zsh, from a new, empty directory. It writes the key to `ca.key` and the certificate to `ca.crt`, using the `secp384r1` curve, SHA-384 and a validity of 1825 days.

```bash
(umask 077; openssl req -x509 -newkey ec -pkeyopt ec_paramgen_curve:secp384r1 \
  -pkeyopt ec_param_enc:named_curve -nodes -sha384 -days 1825 -keyout ca.key -out ca.crt \
  -config <(printf '%s\n' '[req]' prompt=no distinguished_name=dn x509_extensions=ca \
    '[dn]' 'CN=MCP Tunnel CA' '[ca]' basicConstraints=critical,CA:TRUE,pathlen:0 \
    keyUsage=critical,keyCertSign,cRLSign subjectKeyIdentifier=hash))
```